Kwame gave his company's main model a friendly name, `team-default`, on an LLM gateway that exposes the Amazon Bedrock format. Inspecting Claude Code's requests for that name, he finds no effort setting and a fixed thinking budget.

Claude Code doesn't recognize a gateway alias like this as a known model ID. In the Amazon Bedrock or Google Cloud's Agent Platform format, it handles an unrecognized ID by using thinking with a fixed budget rather than adaptive reasoning, and it sends no effort or context management fields. It still sends mid-conversation system messages. Sign-in to a Claude apps gateway, Anthropic's self-hosted gateway, behaves the same way.

To give the alias the capabilities of the model behind it, Kwame can map that model's Anthropic ID to the alias with a `modelOverrides` entry in the settings he distributes to developers.